**Isn't Claude Cowork mostly used by engineers, like Claude Code?**

No. Anthropic reported on April 9, 2026 that the vast majority of Claude Cowork usage came from outside engineering teams. The link to Claude Code that Anthropic drew was about how people work with Claude. Claude Code had helped developers move from handing Claude questions to handing it whole tasks, and Anthropic said it was seeing that same pattern across the entire organization with Claude Cowork.